**Does a Claude API review case contain the flagged message text?**

It doesn't. When Anthropic flags an organization's messages and passes them to the organization to review, the record that the Claude API keeps lists those messages by their IDs and leaves out what the messages say. Code that reads the record therefore gets message identifiers and no message content. This record is called a compliance review case, and the beta endpoint `GET /v1/compliance/review/cases/{case_id}` delivers it under the object name `BetaComplianceReviewCase`.